**Strict tool use versus structured outputs**

Strict tool use (`strict: true` on a tool definition) and structured outputs serve different goals on the Claude API. The first is for tool inputs that match your schema. The second is for a response in a fixed JSON shape. Either one can replace forced tool use, meaning the `any` and `tool` types of `tool_choice`. When using them that way, leave `tool_choice` at `auto`, the type that works on every Claude model.